For a custom `main.py` to control boot on an M5Stack device in place of the UIFlow firmware's own launcher, the stored NVS setting `boot_option` is set to 2, which happens automatically whenever an app bundle ships a root `main.py`. The same step copies the bundle over the MicroPython REPL in paste mode: root `*.py` files land in `/flash/` and `apps/*.py` files in `/flash/apps/`, which the stock launcher scans. A `repl_reset` reboot follows. The script doing this is `install_apps.py`, from the m5-onboard skill in Anthropic's cwc-makers plugin.